Before a developer at a Claude Enterprise organization can pull cost by claude.ai project or project tag from the Usage and Cost Analytics API (a beta capability), the primary owner has two things to do: enable the Analytics API and then create a key. Reporting by project tag won't work with a parent organization's key. What the developer must receive is an Analytics API key that carries the scope `read:analytics`.